Every few minutes, a beekeeping supplier's hive-report explainer shells out to `spire-agent` from Go and parses the output to get a token for the Claude API. The developer would like to fetch it in process.

The go-spiffe v2 library can do that for Workload Identity Federation, using the packages `github.com/spiffe/go-spiffe/v2/workloadapi` and `github.com/spiffe/go-spiffe/v2/svid/jwtsvid`. The JWT source is opened once and closed with `defer`. The token provider then fetches a JWT-SVID, SPIFFE's signed workload token, for Anthropic's audience on each call:

```go
ctx := context.Background()
source, err := workloadapi.NewJWTSource(ctx)
if err != nil {
	panic(err)
}
defer source.Close()

fetchJWTSVID := func(ctx context.Context) (string, error) {
	svid, err := source.FetchJWTSVID(ctx, jwtsvid.Params{Audience: "https://api.anthropic.com"})
	if err != nil {
		return "", err
	}
	return svid.Marshal(), nil
}
```

A failed fetch returns an empty string and the error; success returns `svid.Marshal()`. The function goes to the Anthropic Go SDK as the first argument of `option.WithFederationTokenProvider`.